One request can keep Claude silent around Slack guests in every channel of a workspace that has no guest policy of its own, at the risk of ending running sessions in those inheriting channels. In Python:

```python
client = anthropic.Anthropic()

workspace = client.beta.organization.claude_tag.slack_workspaces.update(
    "slws_011CZkZnWa7xPc3uJfZe5LgT",
    settings={"guest_policy": {"type": "restrict"}},
)
```

The first argument is the workspace's ID, prefixed `slws_` and obtained from List Slack Workspaces. The call is `slack_workspaces.update`, part of the Claude Tag API, which is in beta and offered to Claude Enterprise organizations only.